A contractor designing a table for a pottery-class marketplace copies every name from some example alert rules into a schema. After the first import of Claude security records, two columns stay empty: `stored_at` and `allowed_user_ids`.

Neither arrives from Claude Platform. The sample Security posture detection rules contain three kinds of name. Most are field names of the Compliance API Activity Feed, such as `status` or `actor.type`. `stored_at` is only the samples' label for the time you stored an activity, so the contractor's import job fills it in. Any other name is your own list or alias; `allowed_user_ids`, for example, is a list of `user_id` values kept in your security information and event management (SIEM) system.

The queries are also in no particular query language, so the contractor rewrites each one in the SIEM's own syntax.